An engineer at an online furniture store has an agent that produces product-catalog CSV files. He wants a second opinion on each file from a reviewer that hasn't watched it being built, so he has started writing a separate checking service with its own prompt and conversation history.

Outcomes in Claude Managed Agents (beta) already provide that reviewer. When you define an outcome, the harness that runs the session automatically provisions a grader. The grader evaluates the artifact, here the CSV, against a rubric, which is a markdown document of criteria that you supply.

The grader works in a separate context window. This keeps it from being influenced by the main agent's implementation choices, which is the independence the engineer was trying to build himself. He sends a `user.define_outcome` event with a `description` of the catalog file and a `rubric` holding criteria such as "The CSV contains a price column with numeric values", and the grader comes with it.